**Q: Plaintiff vs. defense in the litigation-legal cold-start interview: what changes?**

The vocabulary used for calibration changes. In the `cold-start-interview` skill of the litigation-legal plugin (anthropics/claude-for-legal), your side routes the terms the interview works in:

- **Plaintiff:** asserting, case value, contingency, and the SOL cliff (SOL meaning statute of limitations).
- **Defense:** responding, exposure, reserves where applicable, and insurance tender.
- **Both/varies:** the interview captures a default and lets the per-matter skills ask again.

A lawyer who answers "plaintiff" therefore discusses case value, while one who answers "defense" discusses exposure. Someone whose side shifts from matter to matter still ends up with a recorded default.